When a company offers Enterprise Frontier Safeguards (beta) to its customers on Claude Platform, Claude Platform on AWS or Claude Models on Google Cloud (Anthropic managed), the organization handling customer traffic is treated separately. That organization alone comes under a different set of rules for Access Transparency, the feature recording access by Anthropic personnel to covered data. The Anthropic account team can tell you which organizations and workspaces have Access Transparency.